While drafting a fellowship application, an immunologist wants to credit the published work behind the method she used to choose her project and needs the exact citation. She had worked through the scientific-problem-selection skill in Anthropic's bio-research plugin, a conversational framework for systematic choice of research problems. Its foundational reference is a paper by M.A. Fischbach and C.T. Walsh titled "Problem choice and decision trees in science and engineering." It appeared in 2024 in the journal Cell, volume 187, pages 1828-1833. The skill gives the citation as follows:

Fischbach, M.A., & Walsh, C.T. (2024). "Problem choice and decision trees in science and engineering." *Cell*, 187, 1828-1833.

The skill describes its framework as based on this paper, so this is the reference to cite for its underlying approach.